**Three packaging edits that make a repository installable on the new major version**

Application code is only part of a Claude API project's move off a 0.x release of the Python SDK. The minimum interpreter the project declares, together with every version in its CI matrix, has to be Python 3.10 or newer, and that change is best proposed separately because the project owner decides it. Locked dependency versions must be resolved again by regenerating the lockfile. Both follow from the central edit, which is bumping the `anthropic` requirement to 1.x, written the same way the project pins it today.